**The custom tool flow in three steps (Claude Managed Agents)**

The custom tool flow hands execution to your application; Anthropic does not run these tools.

1. The session emits `agent.custom_tool_use`, which carries the tool's inputs.
2. Your application reads the event's `evaluated_permission`, runs the call if it is permitted, and replies with `user.custom_tool_result`.
3. The session carries on once no blocking call remains unresolved.

With async tools, the session's status can remain `running` while calls are still open.